An on-call engineer is paged at 2 a.m., opens a channel, pulls in colleagues and dreads the write-up afterward. He wonders how much of this an AI agent could handle. Anthropic tried it: more than a year before Deputy CISO Jason Clinton's CISO guide to agentic AI, the company built a Claude agent for its incident response process. Clinton describes that process as tedious, documentation-heavy and fast-moving, and says the majority of it can be automated given the right context about the production environment codebase. The agent had three tools. It had read-only access to production logs, which contain no PII; access to Slack, to open the incident channel and run the process; and the ability to draft a Google Doc for the postmortem after the incident was resolved.